A data engineer at a logistics company opens Claude Code on Monday and finds every request refused, although the key she uses hasn't changed and worked fine on Friday. The terminal shows a line beginning "Your organization has disabled API key authentication".

Her key isn't mistyped. The message means that the admin of her Console organization has turned off API key authentication, so the API now rejects the key that Claude Code is sending. The change happened on the organization's side, and the way forward for her is to sign in with her claude.ai account.

This wording requires Claude Code v2.1.169 or later. The text after the `·` in the message is a recovery hint, and it tells her which step applies to the place her key came from.